A nightly sync job at a publishing house downloads the full text of every note in a memory store on Amazon Bedrock and compares it with a local copy, just to learn which ones were edited. Ibrahim, who inherited the job, wants to stop pulling text that hasn't changed.

The Claude API's beta memory endpoints on Amazon Bedrock already provide what he needs. Each memory, a text document at a path inside a memory store, is returned as a `BetaManagedAgentsMemory` object. Its `content_size_bytes` and `content_sha256` fields are always set, even with `view=basic`, where `content` is `null`. Changes can therefore be detected without fetching the content.

Ibrahim lists memories with `basic`, the default view on list operations, and compares each `content_sha256` with the value he saved earlier. He retrieves the text only for memories whose value differs.